Changing CRM records from Claude, for example creating or updating a HubSpot contact or deal, adding a company, task or note, or upserting a contact (update if present, create if absent), is possible through Windsor.ai. The changes are confirmed ones, and four systems are covered: GoHighLevel, Pipedrive, Salesforce and HubSpot. The Windsor.ai for CRM & Pipeline plugin handles this with its `crm-manage` skill.